The Background tasks panel in the Code tab of Claude Desktop began listing running dev servers in v1.13576.0, released on 2026-06-16, with actions to stop a server and to open its preview. The Code file viewer improved in the same release. Images, video, and audio played inline instead of showing as text, and Markdown, CSV, and image files refreshed automatically when Claude edited them.